Failures tied to one feature of the `anthropic` Ruby gem can have their own error classes beside that feature: `AccumulationError` for the session accumulator, `APIResponse::ConsumedBodyError` and `Credentials::WorkloadIdentityError`. Problems in the credentials and config layer use `ConfigurationError`. When a typed reader holds a value that doesn't fit its model, the message directs the caller to `Model[:field]` for the raw value and the underlying exception is in `cause`; that error is `ConversionError`.